# Drafting session rules for a multi-day coding agent

When the memory tool appears in a request's `tools`, the Claude API automatically adds a system prompt instruction telling the model to view its memory directory first and record progress. A project that spans many sessions can layer the multisession development pattern on top. Here is one possible set of rules, with the reasoning behind each line.

```text
If no project files exist in /memories, create them before starting real work.
Otherwise, begin by reading them.
Work on exactly one feature at a time.
Mark a feature complete only after verifying it end to end.
Before finishing, update the progress log with what is done and what remains.
```

**Lines 1, 2 and 5** encode the pattern's three parts: an initializer session that sets up the memory files ahead of substantive work, later sessions that open by reading them, and a closing update to the progress log in every session.

**Lines 3 and 4** state the key principle. Written code does not count as finished. If a session ticks off "CSV export" without running it through the whole system, later sessions inherit a false entry and build on it. Requiring end-to-end verification keeps the log accurate from one session to the next.

**Alongside the prompt,** consider enabling compaction for a long-running agent like this one. Compaction summarizes the conversation on the server as it approaches the context window limit, keeping the active context small without bookkeeping in your client. The memory files preserve whatever must survive that summarization, such as the current feature and its verification status.